**Client-side MCP conversion functions: inputs they can reject**

The client-side MCP conversion functions in the Anthropic SDK, such as Python's `mcp_message` and `mcp_resource_to_content`, translate Model Context Protocol (MCP) values into Claude API types. They fail when a value isn't supported by the Claude API. This can happen with an unsupported content type, with an unsupported MIME type, or with a resource link. For resource links there is a remedy: have your MCP client resolve the link first, then convert. In Python the failure is raised as `UnsupportedMCPValueError`.